The LogRocket plugin is an entry in the Claude plugin marketplace that connects Claude Code to LogRocket. Once connected, a user can query four kinds of LogRocket data: session replays, metrics, issues and user behavior. The queries are written in natural language, so the user asks Claude a question in ordinary words and the plugin retrieves the answer from LogRocket.